The tear-sheet skill in the partner-built S&P Global plugin (anthropics/financial-services on GitHub) lists five groups of derived metrics for Claude to compute. Margins cover Gross, EBITDA, FCF (free cash flow) and Operating Margin %. Growth rates cover year-over-year (YoY) revenue, segment revenue and EPS growth. Efficiency ratios are FCF Conversion (FCF/EBITDA), R&D as % of Revenue and Capex as % of Revenue. Capital structure means Net Debt (Total Debt − Cash & Equivalents) and Net Debt / EBITDA. Segment mix expresses each segment's revenue as a % of consolidated total revenue.